Oluwaseun's volunteer sign-up feature in the email-agent demo (anthropics/claude-agent-sdk-demos) crashed when it tried to add a name to a list that had come back empty-handed from storage. His code assumed that saved data would always be there.

An action handler in the demo's UI State and Components System updates state in four moves: it reads the state, falls back to a default value when none is returned, modifies it, and saves it. Inside the TypeScript `handler(params, context)`, with `MyState` holding `items` and `count`:

```typescript
const stateId = 'my_state';

let state = await context.uiState.get<MyState>(stateId);

if (!state) {
  state = { items: [], count: 0 };
}

state.items.push({
  id: `item_${Date.now()}`,
  name: params.name
});
state.count++;

await context.uiState.set(stateId, state);
```

The `if (!state)` check is what Oluwaseun was missing, and it explains why `state` is declared with `let`. The closing `context.uiState.set(stateId, state)` call saves the modified list under the same `stateId`.